**Q: Does Claude Code have anything built in that researches a question on the web and checks its own sources?**

Yes, `/deep-research <question>`. It's the built-in dynamic workflow bundled with Claude Code, meaning a script that runs many subagents in the background while your session stays free.

It fans out web searches on your question across several angles, fetches the sources it finds, cross-checks them, and votes on each claim. You get one cited report at the end, with claims that didn't survive cross-checking already filtered out.

The WebSearch tool must be available for it to work. Dynamic workflows are offered on all paid plans, Anthropic API access, Amazon Bedrock, Google Cloud's Agent Platform, and Microsoft Foundry, and Pro users turn them on from the Dynamic workflows row in `/config`.